**Specification notes: what a CAD backend must expose for Claude for Manufacturing**

The Claude for Manufacturing plugin reaches one CAD backend today, Fusion. Its file `cad-adapter.md` asks that skills be built to an adapter surface, a list of backend-neutral operations, so that adding a second connector later means implementing that list instead of rewriting skills. Three groups from the list follow.

**Variant operations**, for the `design-space-explore` skill. The files `parametric-check.md` and `variant-generation.md` are written against these four:

- Read parameters: list the dimensions and identify which ones drive geometry.
- Apply a parameter set: regenerate the model against one set of values.
- Read computed properties: mass, volume, bounding box and whatever else the tool exposes.
- Create a variant document: a new document or named configuration, never the base.

**Open, apply, save as new**, for `design-space-explore` and path B of `rfq-to-quote`. The backend must copy the open model under a new name and make the copy active before any parameter changes, and the active document's name is read back ahead of the first write. Parameter sets go into the copy alone. The prior model is never saved, edited in place or left active during a write. This sequence has not been run through the connector in the repository.

**Create-from-scratch operations**, for step 7 of `rfq-to-quote`. There are six: create sketch, extrude, hole/cut, fillet, chamfer and read back. Hole/cut covers through, blind and counterbored features, and read back returns bodies, bounding box and volume.